**Why enabling one Claude Design setting doesn't cover both locations**

An admin on a Team or Enterprise plan might switch on the Design template, which brings design work into conversations and the Artifacts tab, and expect claude.ai/design to follow. It doesn't, and the reverse is equally true. These are the two locations where Claude Design runs, and they are governed by independent settings. The claude.ai/design location is known as standalone Claude Design, and it is scheduled to close.